**Two toggles, only one of which obeys**

A podcast network runs its show-notes generator in a Claude Console organization linked to the network's Claude Enterprise parent organization. A developer scripting a year-end tidy-up expects that one switch at the parent will stop activity recording everywhere, with the generator's own switch as a fallback.

Neither route works, because the generator's organization accepted the Enterprise Frontier Safeguards (EFS) terms. A Claude Console organization with EFS cannot disable the Compliance API itself, since Safety Cases and Access Transparency need it. Turning the Compliance API off at the parent leaves it on for that linked organization.

The developer can confirm this on the Compliance page in the Claude Console, where the **Compliance API** toggle is locked on, or by calling the Admin API's Get Compliance Settings endpoint and seeing `state.type` set to `enabled`.